The Playground in the Claude Console works differently in a workspace that uses a customer-managed encryption key (CMEK) on Claude Platform. Two of its features, **History** and **Share**, are turned off there. In addition, new prompts and responses aren't saved in the browser. The change applies to workspaces that use the customer's key.